Two teammates at a logistics startup disagree about where their agent's external tool connections should be written down. Hana wants them beside the call that starts the agent. Dmitri prefers a separate file in the project.

The Claude Agent SDK supports both for Model Context Protocol (MCP) servers, the components that connect an agent to outside tools and data.

Hana's way is configuration in code when calling `query()`. In TypeScript she passes servers in the `mcpServers` option. In Python she passes `mcp_servers` to `ClaudeAgentOptions`.

Dmitri's way is a `.mcp.json` file at the project root, loaded through `settingSources`. It is picked up when the `project` setting source is enabled, as it is with default `query()` options. If the team sets `settingSources` explicitly, it must include `"project"` for the file to load.